Why does every session ID have `local` in the middle? A developer on an event-ticketing chatbot noticed IDs such as `sesn_local_01…` in her analytics table and began writing string replacement code to strip the extra word.

Her self-hosted Claude Managed Agents server has a setting for this, so the cleanup code is unnecessary. `server.id_marker` decides what follows the prefix in each ID that the server creates. Its default, `local`, produces `sesn_local_01…`. The value `none` produces `sesn_01…`, the same shape that the hosted service uses.

```yaml
server:
  id_marker: none
```

The environment variable for the setting is `CMA_SERVER__ID_MARKER`, and it overrides the file. With Docker Compose she edits `compose.config.yaml`; on Kubernetes she edits the server Helm chart's `server.config` value. Either way, she restarts the servers afterward.